Usage can pause for a whole Claude Enterprise organization at once and stay paused until more credits are added. That happens when the organization's ceiling on total spend is its remaining credit balance and the balance hits zero, so each ceiling change has to include the budget owner. This constraint applies to organizations that prepay usage credits.